**Our team policy is to avoid anything labeled beta. For a new Claude cost-tracking job, doesn't that make the older Usage and Cost API the right pick?**

Anthropic's recommendation goes the other way. For new integrations, use the Usage and Cost Analytics API, even though it is in beta. It reports usage and cost with more grouping and filtering dimensions than the older API does.

The older Usage and Cost API (`/v1/organizations/usage_report/messages` and `/v1/organizations/cost_report`) is a legacy API. It remains supported for Claude Console organizations, so a job that already calls it is still on a supported API. An existing integration like that can also be migrated to the Usage and Cost Analytics API.